**Quick curl for Claude-generated file metadata?**

This request calls the Claude Compliance API endpoint that returns metadata for a file the assistant created via tool use:

```bash
curl https://api.anthropic.com/v1/compliance/apps/chats/generated-files/$CLAUDE_GEN_FILE_ID \
    -H 'anthropic-version: 2026-10-21' \
    -H "Authorization: Bearer $ANTHROPIC_COMPLIANCE_API_KEY"
```

Set `CLAUDE_GEN_FILE_ID` to a generated-file id taken from `chat_messages[].generated_files[].id` in the response of `GET /v1/compliance/apps/chats/{claude_chat_id}/messages`. Set `ANTHROPIC_COMPLIANCE_API_KEY` to your compliance API key, which travels as a Bearer token in the `Authorization` header. The call is a GET, and a 200 response carries the file's metadata as JSON.